**Where the API key goes when listing a role's permissions**

A Claude Enterprise organization that lists what an RBAC (role-based access control) Role grants has to present an API key with the request. In the curl example for the Claude API's List RBAC Role Permissions endpoint, the key is stored in the shell variable `ANTHROPIC_API_KEY` and sent as a bearer token. The header that carries it is `Authorization`:

```bash
-H "Authorization: Bearer $ANTHROPIC_API_KEY"
```

Organizations of other types cannot use this endpoint, since the RBAC Roles API is restricted to Claude Enterprise.